A knowledge manager at an employment law practice is skeptical. A general assistant, she says, cannot see the firm's case files, does not know the routines her lawyers repeat, and will not work the way the firm does.

Anthropic's guide "Claude for the legal industry" says Claude connects to the legal technology stack through three building blocks, and each speaks to one of her objections. MCP connectors bring matter data into Claude. Practice-area plugins bundle the workflows that lawyers run most often. An open-source ecosystem lets in-house teams and firms extend Claude to match how they practice. The stack in question, as Anthropic describes it, covers contract lifecycle systems, research platforms, document management, e-discovery, data rooms, and firm-specific precedents and house style.